**MCP Roots: recommendations for servers**

Roots is the Model Context Protocol (MCP) feature, deprecated as of version `2026-07-28`, through which clients expose relevant filesystem locations to servers. A server that uses it SHOULD check for the client's `roots` capability before usage and SHOULD handle cases where roots become unavailable. It SHOULD respect root boundaries during its operations and validate all paths against the roots provided. Finally, it SHOULD cache root information appropriately.